A plant controller reviewing quotes finds three different kinds of steel price behind them and wants to know which one an estimator ought to lean on first.

Anthropic's Claude for Manufacturing plugin answers this in its quote-build skill, which cites a material price to one of three things, in order of preference. First is an actual purchase price with its PO (purchase order) number and date. This is the best basis available and the only one that reflects what the plant actually pays. Second is a current supplier quote, with its validity period. Third is standard cost, clearly marked as standard and labelled with its place in the list: "standard cost (3rd preference, no actual-cost comparable)". That label comes with a reminder that standard cost does not say whether the last job of this kind made money.